`RegisterKey`, `UpdateKey`, and `DisableKey` form the complete deny list for write routes under `/v1/organizations/external_keys` on Claude Platform on AWS, where customer-managed encryption key registrations are managed.

```text
aws-external-anthropic:RegisterKey
aws-external-anthropic:UpdateKey
aws-external-anthropic:DisableKey
```

Wildcard denies are no substitute for this list. `Create*`, `Update*`, and `Delete*` do not match `RegisterKey` or `DisableKey`, so a policy that denies only those patterns leaves both actions unblocked.